Before launching a product-description writer for an online furniture shop, the founder needs a cost estimate. Each request repeats the same long style guide, and much of the catalog does not need an instant answer.

Claude Sonnet 5.5 charges per million tokens (MTok) as follows:

| Item | Price |
|---|---|
| Input | $2 / MTok |
| Output | $10 / MTok |
| 5-minute cache write | $2.50 / MTok |
| 1-hour cache write | $4 / MTok |
| Cache read | $0.10 / MTok |

Prompt caching suits the repeated style guide: on Claude Sonnet 5.5, writing it to the cache costs more than ordinary input, while reading it back costs $0.10 per million tokens instead of $2. That read price is specific to this model's pricing and differs on some other models. For the bulk catalog run, the Batch API takes 50% off both input and output, which works out to $1 and $5 per million tokens.